**I've got the basic call to list organization members working on the Claude API. What options can I add to the URL?**

The beta List Users endpoint, `GET /v1/organizations/users`, takes five query parameters, and all of them are optional:

- `after_id`: a cursor that returns the page immediately after the object with that ID.
- `before_id`: a cursor that returns the page immediately before the object with that ID.
- `email`: filters by user email.
- `limit`: the number of items per page, from 1 to 1000, with a default of 20.
- `roles[]`: filters by organization role and can be repeated. The values it accepts depend on the organization type.

Three of these control paging (`after_id`, `before_id`, `limit`), and the other two (`email`, `roles[]`) filter which members appear.